Two tiers of a personal assistant app share one system prompt and one model, Claude Opus 5.6. Only paying users get lookups on the web. The product manager asks what each tier will say when a mother wants to know how much cough medicine her five-year-old can have.

The prompt contains Anthropic's medication dosing block, `<medical_guidance>` text that has Claude take a child's over-the-counter dose from the product's label. Under it, the answer depends on whether Claude has web search, such as the web search tool:

- **Paid tier, with search:** Claude Opus 5.6 checks the label before answering. That step adds latency and search costs.
- **Free tier, without search:** Claude Opus 5.6 gives no dose. It directs her to the label's dosing chart, a pharmacist or the child's doctor.

The same block serves both tiers, copied exactly as written for that model.